**Q: What does a full QuickDesign command look like for a creator holding a product in a specific room?**

The QuickDesign CLI skill in anthropics/claude-plugins-community gives this example call for Seedance 2.0 R2V, the reference-to-video model:

```bash
quickdesign video generate --provider seedance \
  --reference-image product.jpg \
  --reference-image avatar.jpg \
  --reference-image scene.jpg \
  --aspect-ratio 9:16 --duration 12 --resolution 1080p \
  -p '@Image2 in @Image3, holds @Image1 toward camera. She says: "..." No music score. No subtitles or on-screen text.' \
  -o seg1.mp4 --wait
```

The three references are the product (`@Image1`), the avatar (`@Image2`) and the scene (`@Image3`). The prompt describes only the action and the quoted line, where the `"..."` stands for the actual speech. Its last two sentences suppress a layered music bed and burned-in subtitles, and the result is written to `seg1.mp4`.